An hourly deployment in Claude Managed Agents (beta) is paused at 09:30 and resumed at 12:30. The 10:00, 11:00 and 12:00 firings stay skipped, and the next scheduled trigger comes at 13:00. A scheduled deployment, which creates a session each time its cron schedule fires, does not catch up on occurrences missed during a pause. The operation that resumes it this way is UnpauseDeployment, called as `POST /v1/deployments/{deployment_id}/unpause`.